`POST /credentials/{credential_id}` under a Bundle's URL updates a credential in the Claude Tag API (beta, Claude Enterprise only) and keeps each field that you leave out. Sending `display_name` replaces the name. Sending `allowed_hosts` or `path_prefixes` replaces the whole list. The effect of `auth` depends on the type. For `bearer` or `basic`, it replaces the whole object. For `gcp_service_account_key` or `oauth2_jwt_bearer`, it changes only the fields that you send in it, and `null` resets an optional field.